**`wait_for_idle` in the Managed Agents TypeScript MCP server**

`wait_for_idle` is a tool of the TypeScript MCP server quickstart for Claude Managed Agents (anthropics/claude-quickstarts). It streams a session's `…/events/stream` until that session goes idle, then hands back two things: the text of the agent's reply and the reason the turn stopped. Claude, running in Claude Desktop, Claude Code or claude.ai, uses it as the second step of each exchange with an agent, calling it after `send_message` has delivered the message.